**Q: How is `validate-plugins` (anthropics/claude-plugins-community) organized, and which parts follow the Claude Code CLI?**

The action checks a Claude plugin marketplace in three layers. The canonical schema layer is step 20, `claude plugin validate`, and it tracks upstream because the CLI is installed fresh on each run. The security and policy layer is step 11, a set of invariants that is static by design. The per-plugin quality layer is steps 30, 40 and 41 (clone, validate and aux-parse), and it tracks upstream by using the same CLI.

Step 11 is the exception on purpose. Its invariants are intentionally stricter than the canonical schema, and they act as the organization's policy floor instead of following upstream changes.